# Worked example: widening the boundary around Claude Code

Priya uses Claude Code on a MacBook and a Linux workstation. She begins by typing `/sandbox`, which brings up the sandbox panel, and she selects a mode for the sandboxed Bash tool. Her shell commands are now restricted.

Her project also uses an MCP server and a command hook, and she wants those, together with built-in tools like Edit, behind the same OS boundary. The Bash sandbox alone cannot do that. The whole Claude Code process has to run inside the sandbox runtime, the dev container, or a custom container. She picks the sandbox runtime, `@anthropic-ai/sandbox-runtime`, knowing it is a beta research preview, prepares its settings file, and starts a session:

```bash
srt claude
```

During the task, Claude runs `git clone` to pull a second repository into a subfolder. The runtime has built-in write denies for high-risk paths such as `.git/hooks`, and whether they reach the new clone depends on the machine.

On the MacBook, each deny is evaluated at the moment of the write. Nested files and repositories that appear during the session, including this clone, are covered.

On the Linux workstation, and equally on WSL2, the deny list was built a single time at launch. It reliably protects the project root and includes a best-effort shallow scan for nested copies present then, with semantics described under `mandatoryDenySearchDepth` in the package README. The clone arrived later, so the list does not cover it. The same gap applies to anything produced by `git init` or scaffolding. After an unattended run on Linux, Priya reviews the paths she kept writable and whatever the session created.